**Keeping Claude Desktop's policy when adding Claude Code managed settings**

New Claude Code managed settings can replace the policy that Claude Desktop on third-party (3P) supplies, including the sandbox. The risk arises when an administrator writes the first such settings for a device, an SSH host, or a WSL distribution, for example to keep users' sessions with `cleanupPeriodDays` at `36500`. So that Claude Code continues to apply Claude Desktop's managed policy there, the newly created settings also need `parentSettingsBehavior` with the value `"merge"`.